A developer who wants to adjust Claude's thinking in mid-conversation while keeping the full prompt cache has options on the Claude API. Guidance placed in the latest user message leaves cached tools, system prompt and messages intact, and so does appended per-message effort. Writing out a value that equals its default is treated for caching like no change at all. The cache also survives a different value for the thinking setting `display`.